**What the Claude context window is**

The context window of a Claude model is the full body of text that the model can refer to while it generates a response. The response being written is part of that text. A useful picture is working memory: the window holds what Claude can look at for this request, and it is a separate thing from the large corpus of data the model was trained on.

Capacity depends on the model. Most Claude models have a window of 1M tokens, which is the largest size, and some have 200k tokens. Whatever the size, two things share the space: the conversation history and the new output that Claude produces.

In standard Claude API requests the window fills progressively. It starts empty. The first turn adds a user message and a text response. The second turn's input contains both of those plus a new user message, and its response then joins the input of the third turn. Earlier turns are preserved completely, so usage climbs with each exchange. Chat interfaces such as claude.ai can also manage the window differently, on a rolling "first in, first out" basis.

A bigger window lets Claude work with longer and more complex prompts, yet filling it has a cost in quality. Accuracy and recall degrade as the token count grows, an effect called *context rot*. For this reason, choosing what goes into the window matters just as much as how much room the window offers.